"Did you get it yet?" Kofi's brother texted, three days after buying him paid access to Claude for his real estate exam prep. Kofi had scrolled his inbox several times and found nothing, and his brother was starting to think about buying it again.

When the redemption email for a Claude gift subscription doesn't show up, the recipient should look in the spam or junk folder first. If it isn't there either, the next step is to go back to the sender and ask them to confirm which email address they used or to resend the gift link. Once Kofi has the email or link, he opens it on the web, clicks "Redeem your gift," signs in or creates a Claude account, and confirms redemption.